**The `latency_optimization/results` folder in Claude Cookbooks**

The folder `latency_optimization/results` belongs to the GitHub repository anthropics/claude-cookbooks, known as the Claude Cookbooks. It contains the recorded data that the latency optimization notebook draws on, in three files: `sweep.jsonl`, `baseline.jsonl` and `race.jsonl`. All three share one unit of record, since a single line describes a single task attempt. The first file holds attempts made with prompt caching on, the second holds attempts made with it off, and the third holds the notebook's final run.